Before agreeing to link her order system to Claude, a florist asks the question she asks every supplier: will this show up on my card each month?

If the link runs through Zapier, there is a cost to discuss, since Zapier bills per task. The build-connector skill in Anthropic's Small Business plugin tells Claude to "say the cost out loud" before building. Its reasoning is that an owner who discovers a USD 70 monthly Zapier bill they didn't expect blames the integration, and is not wrong to.

The skill's example wording names both the expected daily task volume and the pricing tier it falls in:

```
This works through Zapier. Roughly 40 tasks a day at your volume, which is
their USD 30 tier. Fine if that's worth it — worth knowing before we build.
```

Those figures are an illustration; the florist's estimate would reflect her own volume.